An associate at a research boutique has finished the groundwork on a company her team has never covered before, and she wants to know which step turns scattered work into one document her director can open in Word. In Anthropic's financial-services GitHub repository, the equity-research vertical plugin includes the initiating-coverage skill, and Task 5, called Report Assembly, is that step. It is the skill's final assembly task, and its stated purpose is to write and assemble the comprehensive final equity research report as a DOCX file. It comes last because it cannot be completed without the work products of Tasks 1 through 4. The repository describes its outputs as draft analyst work product staged for human sign-off, so her director still reviews the report.